**Which arguments change between the preload call and the live call? Python, Claude prompt caching.**

Only two: `max_tokens` and the user message. The model and the system prompt, with its cache breakpoint, stay identical.

```python
client = anthropic.Anthropic()

SYSTEM_PROMPT = [{
    "type": "text",
    "text": "You are an expert software engineer with deep knowledge of distributed systems...",
    "cache_control": {"type": "ephemeral"},
}]

client.messages.create(
    model="claude-opus-5-6",
    max_tokens=0,
    system=SYSTEM_PROMPT,
    messages=[{"role": "user", "content": "warmup"}],
)

response = client.messages.create(
    model="claude-opus-5-6",
    max_tokens=1024,
    system=SYSTEM_PROMPT,
    messages=[{"role": "user", "content": "How do I implement a binary search tree?"}],
)
```

The first call writes the cache and generates nothing, and its `"warmup"` placeholder is never answered. Keep `cache_control` on the system block, because an entry keyed to the placeholder would not be hit by the second call.